**Worked example: fixing a signup form without a terminal**

Priya, a front-end developer, has a Linear ticket about a broken signup form. She dislikes terminals, although her teammates use the Claude Code CLI on the same project.

*Step 1: pick a surface.* She chooses Claude Code Desktop, which offers the same engine as the CLI behind a graphical interface. Desktop is built for visual review, parallel sessions, and managed setup. Had she no preference, the suggested first move would be to install the CLI and run it in the project directory.

*Step 2: reuse the project configuration.* Surfaces can be mixed on one project, because Claude Code runs a single underlying engine in the CLI, Desktop, VS Code, JetBrains, web, and mobile. Her local Desktop session reads the same settings, `CLAUDE.md`, and `.mcp.json` files that a local session in the CLI or an IDE extension would read.

*Step 3: reach the ticket.* For a service such as Linear, the route is an MCP server or a connector. These let Claude Code connect to almost anything, including Notion, Google Drive, and a company's internal APIs.

*Step 4: review the change.* Priya inspects the edits in Desktop's diff viewer and checks the result in its app preview. Desktop also has computer use, provided that her plan supports it.

*Step 5: test in a browser.* For exercising the form itself, the matching tool is the Chrome integration. It controls her browser with her logged-in sessions, and it is intended for testing web apps, filling forms, and automating sites that lack an API.